**Briefing for platform teams: locking down what runs in Claude Code**

**Context.** Anthropic's AI-native SDLC playbook (August 21, 2026) includes sample Claude Code managed settings for a regulated enterprise. Managed settings are pushed by the platform team via MDM or the admin console, and engineers can't edit or override them. Several keys decide who controls the agent's rules and extensions:

```json
{
  "allowManagedPermissionRulesOnly": true,
  "allowManagedHooksOnly": true,
  "disableSideloadFlags": true,
  "allowManagedMcpServersOnly": true,
  "strictKnownMarketplaces": [
    { "source": "github", "repo": "example-corp/approved-plugins" }
  ],
  "requiredMinimumVersion": "2.1.193"
}
```

**Rules.** In the sample, `permissions.deny` keeps secrets out of context and blocks network egress through tools, and `permissions.allow` pre-approves the safe inner loop to prevent prompt fatigue. Setting `disableBypassPermissionsMode` to `"disable"` inside `permissions`, together with `allowManagedPermissionRulesOnly`, means those rules cannot be widened by an engineer, a project file or a command-line flag.

**Extensions.** According to the playbook, `disableSideloadFlags` and `strictKnownMarketplaces` mean that every skill, agent, hook and MCP server on an engineer's machine came through the organization's approved plugin marketplace and never from a home directory. `allowManagedMcpServersOnly` turns the agent's tool surface into an allowlist that the platform team owns.

**Version.** `requiredMinimumVersion` refuses to start on a version under the approved floor, so the controls are enforced by a build the organization has assessed.

**Side effect to plan for.** `allowManagedHooksOnly` permits three kinds of hook (a script that runs before Claude acts): managed hooks, Agent SDK hooks, and hooks from plugins force-enabled by managed settings. An approval gate kept in `.claude/settings.json`, or in any user, project or local settings, stops running. To stay enforced it must be defined in the hooks block of the managed file.

**Caveat.** The playbook calls the sample "a starting point to tailor, rather than a recommendation to copy." Every deny trades against capability, and the repo's data classification sets the balance. The full key reference, including managed-only keys, is at code.claude.com/docs/en/settings.